An account executive is tired of updating deal records by hand after each week of calls. Her company tracks deals in Salesforce, and she would like to think through her deals and keep them current from the AI assistant she already uses.

Salesforce in Claude is the plugin made for this. According to Anthropic's Salesforce case study, it has 37 prebuilt sales skills and lets sellers and agents do three things from within Claude: reason over the full revenue cycle, automate pipeline updates, and take governed action.

The plugin is what Claudeforce launched with. Claudeforce is the August 2026 deepening of the partnership between Salesforce and Anthropic, which brings Salesforce's data, workflows, business logic, and governance directly into Claude. Automated pipeline updates are the capability that speaks to her record-keeping chore.